A developer who is building a Model Context Protocol (MCP) client and wants it to display MCP Apps, the interactive interfaces that servers return, chooses between two paths. One path builds on App Bridge, a module in the MCP Apps SDK. The other uses a framework that supplies React components, which render the app views inside the host application and handle interaction with them. That framework package is `@mcp-ui/client`.